**Q: I've written my first Claude plugin. What do I use to try it out before I submit it?**

Use Claude Code. It is the tool for testing and validating a plugin before you push it to GitHub and submit it to Anthropic's directory. For a plugin folder named `expense-reports`, run these from the folder that contains it:

```bash
claude --plugin-dir ./expense-reports
claude plugin validate ./expense-reports
```

The first command starts a session with the plugin loaded from your working copy. The second catches syntax and schema errors, printing `✔ Validation passed` when the manifest and component files parse, or naming the field to fix. The directory's own README, license, and name checks are not part of that command. They run when you use **Validate** in the developer portal.